A gateway or API client wrapper that all your Claude API calls pass through is the kind of shared place where end-customer attribution should be set. There, find the signed-in end customer in your own records and fetch their user profile's `uprof_` ID, which differs from the ID you use for them internally. Trusting a client-supplied value would let one end customer pass as another's user profile, so never accept one. The ID then travels on each request for that customer in the `anthropic-user-profile-id` header.